**Long coding session with Claude is outgrowing my token budget, but the code from the last few replies has to survive character for character. What fits?**

Keep-tail compaction fits. It is a beta pattern on the Claude API (beta header `compact-2026-09-04`) built on on-demand compaction, where you ask the API to summarize messages into a compaction block. You summarize only the older turns, then send the last few turns after the summary word for word, so the recent code stays exactly as written.

The cost is space. Every turn you keep goes back to Claude at full length, so a longer kept tail means the compaction frees less room. If those recent replies hold large blocks of code, keep only the ones you still need verbatim.